**Porting fallback retry code from the Claude API to a cloud platform**

Retry code that redeems fallback credit tokens (beta) on the Claude API may need different beta handling elsewhere. Betas normally have to match between a refusal and its retry. On Claude Models on Google Cloud (Google managed), the retry has to drop the fast mode beta, `fast-mode-2026-02-01`, which the Claude API simply exempts from matching. On that platform and on Amazon Bedrock, matching is enforced for a beta that is exempt everywhere else, `thinking-binding-controls-2026-08-01`. For models that already have a 1M-token context window, neither request should send the no-effect beta `context-1m-2025-08-07`.